Fatima teaches programming and projects VS Code on a classroom screen. Two things interrupt her lessons with Claude Code: she keeps clicking to open the commands and the thinking so that students can read them, and a small popup appears whenever she highlights text to point something out.

Claude Code 2.1.361, released January 6, 2027, added a VS Code setting for each annoyance, both for the new look:

- `claudeCode.expandByDefault` starts commands and thinking expanded, which saves the repeated clicking.
- `claudeCode.showSelectionActions` can turn off the Quote and Side question popup on selected text.

They are two separate settings. Fatima uses the first so that commands and thinking begin open, and the second to switch the popup off while she highlights text for the class.